**What Anthropic must present to assume the EFS transcripts or review role**

Five checks stand before the transcripts and review roles of a customer-held Amazon S3 bucket set up with the Terraform file for Claude Platform's Enterprise Frontier Safeguards (EFS). Three are exact matches, on `aws:PrincipalOrgID`, `sts:ExternalId` and `sts:SourceIdentity`. The other two test `aws:PrincipalArn`: `ArnLike` against the per-role `each.value.caller_pattern`, and `ArnNotLike` against `local.pathed_roles`. All five govern `sts:AssumeRole`. Setting the source identity through `sts:SetSourceIdentity` faces four of them, because `sts:ExternalId` is dropped. The two trust statements are `AnthropicRolesAssumeWithExternalIdAndPurpose` and `AnthropicRolesNameTheirPurpose`, respectively.